### Mythos and server-side fallback

*Running Claude Mythos 5.1. Can the API auto-retry refusals for it, or only for Fable?*

Mythos 5.1 is covered. Server-side fallback, a Messages API beta that sends a refused request to another model inside the same call, lists these Fable and Mythos models:

| Model | ID |
| --- | --- |
| Claude Fable 5.2 | `claude-fable-5-2` |
| Claude Fable 5.1 | `claude-fable-5-1` |
| Claude Fable 5 | `claude-fable-5` |
| Claude Mythos 5.2 | `claude-mythos-5-2` |
| Claude Mythos 5.1 | `claude-mythos-5-1` |

That makes three Fable versions and two Mythos versions. The beta runs on the Claude API and on Claude Models on Google Cloud (Anthropic managed), and each request needs the `server-side-fallback-2026-07-01` or `server-side-fallback-2026-06-01` beta. For a model or platform that isn't supported, use client-side fallback, where the SDK does the retry.